A beekeeping logbook assistant has a months-old conversation whose first summary, in spring, came from a model without preserved thinking. Everything since has run on `claude-sonnet-5-5`. The developer wonders whether that old step taints the reasoning in this week's replies and considers starting a fresh chat.

A restart isn't needed for that reason. With compaction on the Claude API (beta, header `compact-2026-09-04`), compactions from before a thinking block was produced don't count against it. Thinking produced once a compaction block is in place is bound to that block, so this week's thinking is tied to the spring summary as it stands.

That thinking stays valid through later compactions that meet the conditions: each runs on a model with preserved thinking (one that checks earlier thinking against its conversation), the kept turns follow the summarized messages directly and unchanged, and `system` and `tools` stay the same.